Result shortening in self-hosted Claude Managed Agents applies to long output from Model Context Protocol (MCP) tools. The self-hosted server can store as much as 8 MiB of a result, yet the model might read only part of it. A long result that is within the size limit is therefore not guaranteed to reach the model in full.